**Producer or permitted reader?**

Before looking at whether any message was edited, the Claude API settles a question about each `thinking` block sent back to it: did the current model write this block, or is it among the fixed set of other models that read the writer's blocks? Claude Fable 5.1 reading Claude Opus 5 reasoning gets a yes. Claude Opus 5 reading Claude Fable 5.1 reasoning gets a no. Preserved thinking calls this opening question the model check.